Analysts using a shared table need to know its important columns, how it links to other tables, what can go wrong, and how it is typically used. Columns are listed in a Key Columns table with Column, Type, Description, Example Values and Notes. Joins and parent links, such as a 1:many relationship, go under Relationships. Data quality issues and gotchas go under Known Issues, and typical use cases under Common Query Patterns. These four sections follow the header fields in the schema documentation template of `/explore-data`, a skill in the data analyst plugin of Anthropic's knowledge-work-plugins repository.